The `shared/` directory of the Anthropic TypeScript SDK ecosystem tests contains the common cases and type tests, and the runner copies it into each project's temp copy as `./shared/`. Inside project directories it is git-ignored, so a developer working on a project in place has to copy or symlink it there. A project imports the cases from `./shared/cases` and adds its `shared` directory to the tsconfig `include`, so that `shared/type-tests.ts` is checked too.